# Compatibility sheet: client-side refusal fallback for Claude

Client-side refusal fallback is SDK middleware that retries a refused Claude message on other models. Four separate checks decide whether a project can use it as planned.

## Platform

| Platform | Status |
| --- | --- |
| Claude API | Beta |
| Claude Platform on AWS | Beta |
| Amazon Bedrock | Beta |
| Amazon Bedrock (bedrock-runtime) | Beta |
| Claude Models on Google Cloud (Google managed) | Beta |
| Claude Models on Google Cloud (Anthropic managed) | Beta |
| Microsoft Foundry | Beta |

## Supported model

Twelve models are supported. One is a Haiku model, `claude-haiku-5-5`, and two are Sonnet models, `claude-sonnet-5-5` and `claude-sonnet-5-6`. Three families contribute three each: `claude-opus-5`, `claude-opus-5-5` and `claude-opus-5-6`; `claude-mythos-5`, `claude-mythos-5-1` and `claude-mythos-5-2`; and `claude-fable-5`, `claude-fable-5-1` and `claude-fable-5-2`.

## Client

Python, TypeScript, C#, Go, Java, PHP and Ruby have the middleware. Neither the Rust SDK nor the `ant` CLI does. Two PHP clients need a hand-written retry even though their language is covered: the Amazon Bedrock (`bedrock-mantle`) client and the Microsoft Foundry client. They have no beta namespace, and the middleware handles only calls made through it.

## Fallback target

The models named in the fallback list are unrestricted, and so is the list's length. The practical limit is pricing. An entry whose model isn't among the permitted fallback models gets an answer at the normal price and earns no credit.